**Worked example: one bug fix with three advisor calls**

A coding agent runs on the Claude Messages API with the beta advisor tool (`advisor_20260301`, header `advisor-tool-2026-03-01`), using `claude-opus-5-6` as the advisor. The executor, the cheaper model doing the work, has Anthropic's suggested timing and advice-handling blocks in its system prompt. The steps below show what those blocks ask for on a multi-step fix to a date parser.

**Orientation.** The executor locates the parser and reads it. Under the suggested prompt this is not substantive work, so it precedes any consultation.

**Call one.** Before editing, the executor invokes `advisor()`. It passes no parameters, because the task, the tool calls and their results are forwarded on their own. The advisor suggests that time zone handling is at fault.

**Call two.** A log file read earlier points to locale handling instead. The prompt tells the executor not to switch silently, and to ask in this form: "I found X, you suggest Y, which constraint breaks the tie?" The advisor saw the log but may have underweighted it, and a further call is cheaper than pursuing the wrong branch.

**Implementation.** The executor edits the code and its test passes. Had it ignored the advice, that pass would not show the advice was mistaken, since the test may not check what the advisor was checking.

**Call three.** The executor commits the change and only then asks for a final review. An advisor call takes time. If the session ended during it, the commit would survive, while an unwritten fix would be lost.

Recurring errors or a contemplated change of approach would each have justified another call. A short reactive task, where fresh tool output dictates the next move, would not need repeated ones.